**Strings that break the tag value rules**

An empty string, a 257-character string, `Anthropic:internal`, and a name with a trailing space all fail as project tag values in the Claude Admin API beta. The first two fall outside the 1–256 character range, the third begins with `anthropic:` once case is ignored, and the last ends in whitespace, which is barred at either end. Text with a tab, a line break, another control character or an invisible character (a zero-width space, a joiner inside a combined emoji) fails too. Under these character rules, inner spaces and commas are fine.